**Questions and answers: the quality component of OEE in Claude for Manufacturing**

*How does the daily-production-report skill calculate quality?*
In this skill from Anthropic's Claude for Manufacturing plugin, quality is one of three factors of OEE, beside availability and performance. The formula is:

```
Quality = good count / total count
```

Total count covers good, scrap and rework, according to the convention that the plant itself uses.

*Why is rework singled out?*
The skill's OEE reference calls rework the ambiguous one. A reworked part ends up conforming, but it was not made right the first time, and for that reason first-pass yield leaves it out of the good count.

*How does a reader know which convention a report used?*
Claude is told to state it on every run, in a single line beneath the table. If the plant's export has a rework column, the line gives quality as good ÷ (good + scrap + rework), first-pass yield. If the export lacks that column, the line gives good ÷ (good + scrap) and notes that first-pass yield could not be applied.

*Can the "no rework column" caveat be printed every time?*
No. It belongs only to exports without the column. Attaching it to an export that has one would be a false statement about the plant's data.

*Does quality get its own figure, or only a share of the composite?*
It gets its own figure. The skill makes separate reporting of all three components a done-when condition and bars Claude from reporting composite OEE alone. An OEE of 62% that comes from quality brings together different people than the same 62% from availability, which is a maintenance problem. A plant manager learns from the composite that the day went badly and from the components who to call.